**I picked Opus 5.5 in Claude Code and it immediately bounced me back to Opus 4.8. Is this a bug?**

No. Claude Code sends a test request for the model you pick, and your cloud provider or LLM gateway refused it. The message looks like this:

```text
Switched back to Opus 4.8 because Opus 5.5 is not available to you on Amazon Bedrock
API error: 403 ...
```

The useful part is the error at the end. Resolve that error first. Then choose the model again, or run `/model` followed by your provider's ID for that model. If the error concerns access or permissions, the Claude Code setup guide for your provider (Amazon Bedrock, Google Cloud's Agent Platform, or Microsoft Foundry) is the place to look.